Two equity rules appear among the core linkages of the 3-statement-model skill's formula reference, in the model-builder agent plugin of Anthropic's anthropics/financial-services repository. The first connects the balance sheet (BS) change in Common Stock/APIC (additional paid-in capital) to equity issuance in cash from financing (CFF). The second carries the equity raised in Year 0 forward as the opening equity of Year 1.

```
Equity Raise:         ΔCommon Stock/APIC (BS) = Equity Issuance (CFF)
Year 0 Equity:        Equity Raised (Year 0) = Beginning Equity (Year 1)
```